**Q: One reviewer asked for a variable rename and another questioned my whole design. Is PR Steward going to act on both?**

By default it treats them differently. PR Steward is the Claude agent that addresses review feedback on GitHub pull requests you open. The rename is a small request, like asking for an added test, so PR Steward pushes the change and resolves the thread.

The design comment is a large or design-level request. PR Steward replies to it, but it doesn't push and it leaves the thread unresolved. The exception is when the reviewer says which change to make.

As instructions to Claude, these defaults describe PR Steward's aims. A repository can change most defaults through `.claude/skills/steward/SKILL.md`.